# Worked example: a report project in Claude Desktop on Claude for Government

An analyst uses Claude Desktop, connected to Claude for Government with web search enabled and left at its default approval setting, to draft a quarterly report over several sessions.

**Setting up.** She creates a project, writes instructions, adds a link and references a folder of spreadsheets. All of this is saved in the application data directory on her own computer. The spreadsheets stay on her local disk; nothing is placed in a project store on the service, because there isn't one.

**Reading files.** When she asks for a summary of one spreadsheet, Claude uses its file tools to read it from disk at that moment. The files were never vectorized or indexed. The content that Claude reads is treated like the rest of the conversation: it goes through the Claude for Government service to the model endpoint in an inference request and is not retained.

**Searching.** She asks for public background figures. Because **Require approval for each search** is on by default, nothing is sent yet. Claude rewrites her query as a generic, de-identified search request and displays the exact text. The search goes out once she approves it.

**Coming back.** During the first session she settles on a short format for the report. Preferences and decisions of this kind are what the project's memory is for: it carries short notes from one session to the next.